A freelance developer named Tomás has installed the Zoom plugin for Claude and tried slash workflows such as `/start` and `/debug-zoom`. He wonders why he can't call up the guidance on Zoom's server framework in the same way.

That guidance is in the plugin's `rivet-sdk` skill, which covers the Zoom Rivet SDK. The skill is background reference, and its front matter marks it as not user-invocable and lists its trigger phrases:

```yaml
user-invocable: false
triggers:
  - "rivet"
  - "zoom rivet"
  - "@zoom/rivet"
  - "rivet javascript"
  - "rivet sdk"
  - "rivet webhook"
  - "rivet oauth"
  - "rivet lambda"
  - "rivet team chat"
  - "rivet chatbot"
```

All ten triggers contain the word "rivet". They range from the bare name to specific topics such as webhooks, OAuth, Lambda, Team Chat and chatbots. The Zoom plugin is partner-built and lives in Anthropic's anthropics/knowledge-work-plugins repository on GitHub.